A bike shop owner has just installed the Claude for Small Business plugin from the Claude marketplace. Claude knows nothing yet about his shop, and none of his software is hooked up. He wonders what to type first.

The first step is onboarding, and there are two ways to start it. He can run a command:

```
/smb-onboard
```

Or he can say "set me up" in ordinary words. Both lead to the same process: Claude learns the business and helps him connect his tools. This matters because the plugin's 43 workflows run inside the tools an owner already uses, so onboarding is where the shop's software gets linked to Claude.